To make `bypassPermissions` mode unavailable to everyone under a Claude Code policy, an administrator edits the managed settings, the centrally deployed configuration whose values personal and project settings files can't override. The change is a single entry nested within `permissions`, next to the `deny` and `allow` lists. Its value is the word `"disable"`, and the full entry reads `"disableBypassPermissionsMode": "disable"`.